**Q: I'm on lesson 39 of AI Fluency for Scientists and can't think what a better model would let me change. Do I have to invent the rule myself?**

Claude can draft candidates for you. In this Claude Academy course (beta), you go to your course chat and have Claude run your personal benchmark, examine the items it fails, and propose three rules. The prompt is:

```
Run my benchmark, and look at the items you fail. If a future model passed them reliably, what could I do differently in my work? Give me three rules in this form: when this item passes this reliably, I will make this change and keep this check.
```

You then pick one and challenge it, keeping any check that protects patients or that a regulator requires.